`.claude/hillclimb/support-desk/single/traces/` is the folder that the support-desk runbook in Anthropic's single-agent-loop-kit repository points to when the single-loop agent loses a task against the original router-and-subagents baseline. The runbook says to read that task's trace there before drawing a conclusion. It also states that the output of the baseline-versus-single comparison stands as it is: "Whatever the comparison prints is the result."